`cache_control:` can appear in two places in an Anthropic Ruby SDK request. Inside a content block, it marks that block for Claude API prompt caching. As a direct argument to `messages.create`, alongside `model:` and `messages:`, it leaves placement to automatic handling: the marker lands on the last cacheable block of the request.

```ruby
message = client.messages.create(
  model: :"claude-opus-5-6",
  max_tokens: 16000,
  cache_control: { type: "ephemeral" },
  system_: [{ type: "text", text: long_system_prompt }],
  messages: [{ role: "user", content: "Summarize the key points" }]
)
```